`site-analytics` is the component of the Hermoso Ads Reporting plugin for Claude that reads the user's website analytics with Hermoso. From Google Analytics 4 it reads traffic and conversions by source, campaign and landing page. From Google Search Console it reads queries and pages, and it also reads search data from Keyword Planner.